**Five model families for customer-paid requests**

A product that mixes Claude models can compare its model IDs against five families. From Haiku, the supported IDs are `claude-haiku-4-5-20251001` and `claude-haiku-5-5`. Fable has `claude-fable-5`, `claude-fable-5-1` and `claude-fable-5-2`. Sonnet covers `claude-sonnet-4-6`, `claude-sonnet-5`, `claude-sonnet-5-5` and `claude-sonnet-5-6`. Mythos includes `claude-mythos-preview`, `claude-mythos-5`, `claude-mythos-5-1` and `claude-mythos-5-2`. Opus is the largest group: `claude-opus-4-5-20251101`, `claude-opus-4-6`, `claude-opus-4-7`, `claude-opus-4-8`, `claude-opus-5`, `claude-opus-5-5` and `claude-opus-5-6`. These are the models supported by Linked billing, the Claude API beta that bills requests to a customer's Claude organization.